`api_key`, `auth_token`, `credentials`, `config` and `profile` are the five credential arguments of the Claude API Python SDK v2, and a client takes at most one. Supplying two or more to the constructor, or in a single `copy()` or `with_options()` call, raises `ValueError`. An argument set to `None` is not counted. In v1 the exception was `TypeError`, raised only for two of `credentials`, `config` and `profile`.

```python
client = Anthropic(api_key=key, auth_token=token)  # raises ValueError in v2
```